**Blocking with a `PreCompact` hook**

A `PreCompact` hook runs before Claude Code compacts the conversation, and it can block the operation in two ways. It can exit with code 2, in which case the stderr message is shown to the user for a manual `/compact`. It can also return JSON:

```json
{ "decision": "block" }
```

Blocking an automatic compaction that was triggered to recover from a context-limit error makes the current request fail.